**The Idle compaction row in `/config`**

**Idle compaction** is a row in the `/config` menu of a Claude Code terminal session. It turns idle compaction on or off, meaning whether Claude Code summarizes a long conversation you've stepped away from. Your choice is saved to your user settings, `~/.claude/settings.json`, and applies right away. The row requires Claude Code v2.1.302 or later.